**Q: My understanding is that the Floot plugin for Claude only makes web apps, so phone users would be stuck with a browser. Is that right?**

No, that's mistaken. Floot's Claude marketplace listing says an app built with the plugin can also be shipped as an iOS and Android app, to the App Store and Google Play. The web version is one outcome: Claude writes the code in a Floot project and puts it online as a web app at its own address. Shipping to the two mobile stores is described as a further option for that app. Floot's headline in the marketplace names both kinds of output, websites and mobile apps, built and hosted with your own Claude subscription.